A fake website with a fraudulent login page is typically the middle step of an attack on a company. Before it, attackers collect public information about the organization and about its executives and employees, which they use to build the lure. After it, the credentials that victims hand over help the attacker reach internal systems and the organization's most valuable and sensitive assets. This three-stage sequence, sped up by AI, is described in Anthropic's July 2026 article about the AI cybersecurity platform Outtake.